**Postmortem: a thread replay that failed with `thread_unsupported_request`**

*Setup.* A research agent used message threads, the Claude Messages API beta (header `message-threads-2026-08-12`) in which a create request stores the conversation and continue requests send only new messages. The team wrote the `thread` field by hand. Their create request had one `cache_control` breakpoint on `tools` and one on `system`, and every request marked the last block of its `messages`.

*What happened.* Five turns succeeded. Turn six got a 404 with `thread_not_found`, so the agent resent its saved conversation in a new create request. That request returned a 400 error with the code `thread_unsupported_request`.

*Cause.* Any request with `thread` may hold 4 breakpoints at most. On continue requests the agent used three: the `tools` and `system` breakpoints, which keep working on later turns and are counted again each time, plus the new one. Breakpoints on stored messages can't be moved or removed once sent, but they don't count. The replay resent those messages with their markers attached: two, plus five old ones, plus the new one, made eight. A top-level `cache_control` would have counted as one more.

*Fix.* The replay routine now does the following:

1. It strips breakpoints from earlier messages in the local copy and keeps one on the last block.
2. It drops any response that stopped with `schema_enforcement_failed`.
3. It sends the full conversation with `system`, `tools` and `"thread": {"type": "create"}`.
4. It continues from the `id` of the new response.

*Alternative considered.* The SDK thread helper sends this create request once by itself after `thread_not_found` and omits the breakpoints of earlier turns. Its replay can still include a `schema_enforcement_failed` response, which doesn't belong in a replay, so step 2 would remain the team's job.